**Q: One-hour cache writes are pricier, so sticking with five minutes is always cheaper on the Claude API. Correct?**

Not always. A 1-hour prompt cache write bills at 2x the input price, against 1.25x for the default 5-minute duration, but the longer duration wins once enough turns arrive after a pause. In Anthropic's tests, when 1 turn in 10 followed a pause, the 5-minute default cost 54% more than the 1-hour option. When only 1 turn in 20 did, the two came out about the same.

Choosing the 1-hour duration has no quality cost, and on the earlier models where this was measured the cache stayed warm after a pause. Count the gaps between your own requests before you decide.